**Binding a class to thread replies in Java and C#**

Teams working in Java or C# often want Claude's structured output as an instance of their own class. With message threads (Messages API beta, header `message-threads-2026-08-12`), the type goes in at the point where the SDK helper is built, and it can't be changed on later turns. A Java developer names the class while calling `thread(...)`:

```java
outputConfig(MyClass.class)
```

A C# developer supplies the type as a generic argument instead, through `client.Beta.Messages.Thread<T>(...)`.